**Q: So I moved my Python Agent SDK app to Claude Opus 4.7, thinking is on, and yet I get no thinking text at all. Did I break something?**

This is most likely the default at work. On Claude Opus 4.7 and later, the API default for the thinking `display` field is `"omitted"`, so thinking text isn't returned unless you ask for it. Set `display` to `"summarized"` in your `ThinkingConfig`, the dict you pass to the `thinking` option, to receive thinking content in `ThinkingBlock` outputs.

```python
from claude_agent_sdk import ClaudeAgentOptions

options = ClaudeAgentOptions(
    thinking={"type": "adaptive", "display": "summarized"}
)
```

The `display` field is available on the `adaptive` and `enabled` variants of `ThinkingConfig`, while the `disabled` variant has only `type`.